**Resources in an MCP server**

A resource is something that a Model Context Protocol (MCP) server defines to expose data to its clients. Resources play a role similar to GET request handlers in a typical HTTP server: the client asks for data, and the server returns it. They suit any scenario where a client needs to fetch information from the server. Document mentions, where a user references a file by name, and file browsing are two features that resources enable.